**I registered `http://localhost:8080/callback` exactly as instructed, and MCP sign-in still fails with a redirect URI mismatch. I'm on Claude Code v2.1.229. What did I get wrong?**

Probably nothing; the version is the likely cause. Claude Code v2.1.229 sent `http://127.0.0.1:PORT/callback` as the OAuth redirect URI instead of `http://localhost:PORT/callback`. MCP servers that compare the URI exactly against the registered one rejected the sign-in for that reason. Claude Code v2.1.231 restored the `localhost` form. You have two ways to recover. Upgrade Claude Code, or temporarily add the `127.0.0.1` form to the server's registered redirect URIs, which for your port is `http://127.0.0.1:8080/callback`.